**Q: I'm new to Anthropic's analytics API. Is there a way to see how many of our tokens went through batch compared with priority or ordinary traffic?**

Yes: add `group_by[]=service_tier` to a request to `GET /v1/organizations/analytics/usage`, the beta Get Token Usage By Dimension endpoint. Each row's `group.service_tier` then tells you the service tier at which that usage was served. The possible values are `batch`, `flex`, `flex_discount`, `priority`, `priority_on_demand` and `standard`.

Expect nulls in two situations. The field is populated only when `service_tier` is in `group_by[]`, and even in a grouped query it is null for usage that has no service tier, such as code execution. The endpoint requires an API key with the `read:analytics` scope or an Admin API key, and it returns a 400 error for organizations with HIPAA readiness enabled.